`max_tokens` ends a Claude API response partway when the prompt asks for more text than the limit allows. The Claude Cookbook notebook on sampling past max tokens, published May 8, 2024 and set to the legacy Claude Haiku 4.5 (`claude-haiku-4-5`), shows the effect. Its request used `max_tokens=4096` and asked for five stories of at least 1000 words each. The output broke off mid-sentence in the fifth story, and printing `message.stop_reason` in the Anthropic Python SDK gave `max_tokens`.